**Q: Am I right that the vidIQ connector for Claude can pull YouTube transcripts and comments, and not only keyword data?**

Yes. The vidIQ listing in the Claude marketplace names transcripts and comments among the things Claude can research on YouTube through the connector. The full research list in that listing covers YouTube keywords, trends, outlier videos, channels, competitors, transcripts, comments and performance data. Keyword research is therefore one item of eight. The connector's tool list reflects this breadth, with vidiq_keyword_research for keywords sitting alongside vidiq_video_transcript, vidiq_video_comments and vidiq_outliers.